Developers who reach Claude through Microsoft Foundry, Claude Models on Google Cloud (Google managed), Amazon Bedrock, or Amazon Bedrock (bedrock-runtime) can reduce cost and latency on prompts that repeat the same prefix. The route on those four platforms is the Messages API, and no model is excluded, since support covers all models. The feature that provides this is prompt caching, which carries the status "Available" on each of them.